A museum's collections app shows curators an approval box whenever the cataloging agent stops, yet its code handles only shell commands and misses pauses from other tools. The fix starts with knowing when Claude Managed Agents (beta) pauses a call. The outcome `ask` has two causes: the tool's permission policy is `always_ask`, where every call waits, or the policy is `auto`, where the server evaluates each call, and it reached no determination.

Such a call reaches the application as one of three events: `agent.tool_use` for the agent toolset, `agent.mcp_tool_use` for an MCP toolset, or `agent.custom_tool_use` for a tool that the application runs itself. The curators' app should watch all three, check whether `evaluated_permission` is `"ask"`, and reply to each such call with a `user.tool_confirmation` event.